**Minimum GitLab permissions to sync organization plugins**

If the goal is only to let Claude sync a GitLab-hosted plugin marketplace to a claude.ai organization, without creating a webhook, the Reporter role or higher is needed, plus read permissions on the access token. On a fine-grained token those are **Repository: Read**, **Branch: Read**, and **Project: Read**. On a legacy token, one scope covers it: `read_api`. The GitLab configuration that stores this token is a public beta feature.